Veterinary clinics use a front-desk app with four screens: open chat, a "take action" button, a "book appointment" button, and a read-only help panel. Its developer has been adding prompt lines such as "never use tools here" to steer each screen.

The Claude Messages API controls this with one request parameter, `tool_choice`. The Java and PHP SDKs spell it `toolChoice`, and the C# and Go SDKs spell it `ToolChoice`. Each of its four options matches one screen:

- `auto`: Claude determines whether to call a tool (open chat).
- `any`: Claude must call one of the tools and picks which ("take action").
- `tool`: Claude must call the tool you name ("book appointment").
- `none`: Claude can't call tools (help panel).

`any` and `tool` force a call. They return a 400 error on Claude Fable 5.2 and 5.1, Mythos 5.2 and 5.1, Opus 5.6 and 5.5, and Sonnet 5.6 and 5.5.